The prefix `BetaManagedAgents` (written `BetaManagedAgents*` as a pattern) labels Claude Managed Agents types in several Anthropic SDKs, where the feature is in beta. What carries the prefix depends on the language. In Go it appears on event types, and in PHP on params. C# and Rust apply it to types. Java uses it as well, in an SDK that offers Managed Agents classes and builders.